**Q: I'm a bit puzzled. I pull recent projects from the Compliance API every hour with a creation-time filter and a generous overlap, but a full listing showed a months-old project that my job never picked up. How does that happen?**

A project can join the list returned by `GET /v1/compliance/apps/projects` (the List projects endpoint) while carrying earlier timestamps. Its dates can fall before the start of your polling window, so a time filter such as `created_at.gte` excludes it even though it is new to the list.

To list those projects too, omit the time filters, meaning the `created_at` and `updated_at` query objects, and page through the results. Deduplicating by `id` lets you spot the entries you have not yet stored.

```bash
curl https://api.anthropic.com/v1/compliance/apps/projects \
    -H 'anthropic-version: 2026-10-21' \
    -H "Authorization: Bearer $ANTHROPIC_COMPLIANCE_API_KEY"
```